Receptionists at a veterinary clinic paste meeting IDs from calendar invitations into an internal booking tool, complete with the spaces, like "123 456 7890". The clinic's part-time programmer notices that pet owners cannot get into the embedded video consultations made from those entries.

The tool uses the Zoom Meeting SDK, and the Meeting SDK Signature Playbook in the Zoom plugin for Claude (in anthropics/knowledge-work-plugins) states that `meetingNumber` must be digits only. The pasted value contains spaces, so it breaks that rule. The programmer should reduce it to `1234567890` before using it. The meeting number also appears in the signature payload as the field `mn`, and the playbook lists a wrong `mn` format among the causes of an "Invalid signature" failure, so the same digits-only value belongs there too.